On the same afternoon, a deal negotiator has two vendor agreements open. One comes from a very large corporation and the other from a young startup. Both depart from her company's preferred terms, and she asks whether she should press the same points with each.

The vendor-agreement-review skill in Anthropic's commercial-legal plugin, found in the claude-for-legal repository, treats the identity of the other side as part of the review. The last item on its checklist of quality checks before delivery reads: "Counterparty context considered (BigCo vs. startup — affects what's worth fighting over)". The counterparty is the other party to the agreement, here the vendor.

Before delivering either review, Claude is told to confirm that it considered who the counterparty is. The reason given is practical: whether the vendor is a big company or a startup affects which contract points are worth fighting over.